A book-club platform lets organizers paste an identifier into a form to pick which reading guide Claude discusses. During testing, one organizer pastes an ID from another club's chat and gets a summary of that club's unpublished guide.

The Files API is working as designed here. A file is scoped to the workspace it was uploaded in, not to an end user, conversation or session, and any request in that workspace can reference it. Since every club's guide lives in one workspace, any valid `file_id` resolves.

File IDs from untrusted sources must therefore never be accepted. The developer should drop the paste field, keep a server-side record of which `file_id` belongs to which club, and let organizers choose by title. Files that must stay separate belong in their own workspace, accessed only with keys scoped to that workspace.